**How is the Claude for commerce shopping agent more than a search box with a chat skin? And does it forget everyone between visits?**

It does several things a search box doesn't. From a need that the customer describes, it searches the catalog, compares finalists, and produces a shortlist with a recommendation. For a larger goal such as a trip, an event, or a room, it plans a coordinated set of items and fits them to a budget. Products, comparisons, plans, order status, and the cart appear as UI components rendered in the conversation.

It doesn't forget what it was told to keep. When a customer asks the agent to remember something, it applies that in later sessions.